Nadia, an IT administrator at a logistics firm, set her organization's Claude chats to delete after 30 days and told the security lead that nothing older would exist anywhere. The lead asked whether that included the compliance feed.

It does not. In Claude Enterprise, a custom retention window governs how long members keep their conversation content. Data reached through the Compliance API, the record that carries activity feed events, chat data and file content, follows its own retention model. The activity feed and remote session transcripts, meaning sessions run on Anthropic's servers rather than on a member's machine, are kept for six years regardless of the window. Local session transcripts from Cowork and Claude Code follow a finite custom window when one is set, or six years when none is. Nadia corrected her note: a short window limits what members keep, not what the compliance record holds.